**If an admin changes our workspace's default inference geography next week, do the Managed Agents agents I created last month keep the old default? None of them has a geo pinned.**

They don't keep it. When a Claude Managed Agents agent has no `inference_geo` in its `model` object, each model request follows the workspace's default inference geo at the time that request is served. The default that applied on the day you created the agent, or when a session started, isn't what counts. Requests served after the admin's change follow the new default.

To fix the geography instead of following the default, set a pin of `"us"` or `"global"` on a model that supports geographic inference pinning:

```json
{"id": "claude-opus-5-6", "inference_geo": "us"}
```

The pin is checked against the workspace's `allowed_inference_geos`.